# On-call runbook: a Claude Managed Agents session has stopped making progress

**Scope.** This entry is for services built on Claude Managed Agents (beta) that learn about session state through webhooks.

**1. Confirm the notification.** Webhooks report session state changes so that the application doesn't need to poll. They go to an endpoint registered in the Console. The receiver must verify each delivery with HMAC before acting on it. Expect little in the body: the payload is thin, and the details come from a follow-up fetch.

**2. Open the session in the Console.** The session viewer needs no code and shows the transcript, per-tool stats, cost and threads. When handing the incident to a colleague, append `?event={event_id}` to the link so that it lands on the event in question.

**3. Look for `budget_reached`.** A session created with a `budget` has a hard dollar cap, and it pauses with `budget_reached` when the cap is hit. The session can continue: either change the budget or remove it, and it resumes.

**4. Check the unit before raising the cap.** Budget amounts are in cents. Someone who wrote `"500"` intending five hundred dollars set a limit of $5, which would explain an early pause.

**5. If the work is scheduled, inspect the deployment.** Agents that run on a recurring cron schedule do so through scheduled deployments, which consist of deployments and their deployment runs. A deployment supports both pause and auto-pause, so missing runs are a reason to check whether it is paused. Deployments also have deployment budgets, so review that budget as well.